Computer use is the Anthropic-provided tool on the Claude API for interacting with GUIs, web apps or other visual interfaces. Claude takes screenshots and issues mouse and keyboard commands. The tool has two hosting options. In the self-hosted option the developer runs the environment, and in the other option the environment is Anthropic-hosted. For this reason computer use is classed as either client-side or server-side.